**Q: Someone quoted me "3x more code" for Smartsheet's Claude Code users. That's a before-and-after number for the same engineers, isn't it?**

Not quite: the 3x figure compares engineers with their peers. Smartsheet reported that its 500+ engineers using Claude Code shipped 3x more code and merged 31% more pull requests than peers on the same teams.

The comparison against earlier output is a different number and covers a narrower group. Smartsheet's highest-performing engineers reached 5 to 7x their previous output. A third measure applies to the organization as a whole, where cycle time dropped 28%. All of these are results from Anthropic's Smartsheet case study.